**I have a folder of portfolio pages sitting in Folder and would love to get it online. Do I need to own a domain before the Folder plugin for Claude can do that?**

No domain is needed. The `folder-websites` skill in the Folder plugin, listed in the Claude Marketplace, covers putting a folder from Folder online as a website in either of two places: at a free name on folder.dev, or at a domain that the person owns. Taking the site down again is part of the same skill. A portfolio fits its stated purpose, since the listing says to use it for requests to put a site, a portfolio or a folder of pages online.